**One project shows up under two different cost code values in the same report. I thought a report always used the project's current tag. Is this a bug?**

This is expected behavior. In the Usage and Cost Analytics API (beta, header `analytics-usage-cost-2026-08-24`), rows that share a project ID but carry different tag values tell you that someone set, changed, or removed the project's tag value during the range you requested.

Every value with usage or cost attached receives a row of its own. For example, if a project's cost code tag was switched partway through the range and the project had usage under both values, the report lists that project ID twice, once per value.